**Q: We're evaluating models for an edtech product. How did Amira Learning land on Claude, and who judged the output?**

A: Amira Learning, maker of the Amira AI reading tutor, tested widely before choosing. Ran Liu, its Chief AI Scientist, said in Anthropic's case study: "We conducted extensive benchmarking across a variety of commercial and open-source models and found that Claude performed exceptionally well." Human content experts evaluated the quality and educational value of the dialogues Claude generated, and Claude consistently earned high scores from them. The case study does not say which Claude model version was tested.